# Design note: a per-repository activity dashboard for Claude Code

**Goal.** Show, for each repository, how many conversational Claude Code sessions started and how many commits and pull requests came out of them. All machines export OpenTelemetry metrics to one shared collector.

**Repository dimension.** Every machine sets `OTEL_METRICS_INCLUDE_REPOSITORY=true`, which requires Claude Code v2.1.269 or later. Claude Code then tags metrics and events with `vcs.*` attributes that identify the session's repository. These attributes reach only our exporters, because Anthropic's telemetry excludes every `vcs.*` key. Panel filters use lowercase names, since the values are lowercased. Credentials, query strings, and fragments from a remote URL never appear in the values.

**Unattributed row.** Some data arrives with no repository attributes. That happens when a session has no `origin` remote, when the remote isn't URL-shaped, or when the user's home directory is the only enclosing repository. The dashboard collects this data in a separate row so that totals still add up.

**Sessions panel.** The panel uses `claude_code.session.count`, which increments at the start of each session. It includes the `start_type` values `"fresh"`, `"resume"`, and `"continue"`. It excludes `"agents_view"`, which marks the `claude agents` dashboard process. That process is a user-launched local UI and would inflate a count of conversations.

**Output panels.** `claude_code.commit.count` supplies the commits created via Claude Code. `claude_code.pull_request.count` supplies pull requests, and it increments for merge requests too. Creation through a shell command and creation through an MCP tool both feed this one counter, so a single panel covers both routes.